While writing an internal runbook for a hotel-booking assistant, an engineer gets stuck on one line: when the automated checks flag something, can a person at Anthropic look at it? The company has two Claude Platform workspaces with different storage setups, and he suspects the answer differs between them.

It can differ, and Anthropic Human Review, also called Human Review, decides it. With Anthropic Human Review on, a small, specialized team at Anthropic can review what automated safety monitoring finds. That monitoring is the set of automated systems that look for patterns of misuse across many requests.

For the workspace on Anthropic-managed storage, meaning storage that Anthropic runs, the runbook entry depends on whether the setting is on. For the workspace on Enterprise Frontier Safeguards (EFS), the beta offering that writes data to storage the customer owns, the entry is fixed: Anthropic Human Review is always off.